**I inherited a repo that calls Claude through Google Cloud, and grep turns up several model strings containing `@`. Which of them are deprecated?**

Claude Models on Google Cloud (Google managed) lists four deprecated models, and each ID ends in `@` plus a date:

- `claude-opus-4-5@20251101` is Claude Opus 4.5.
- `claude-opus-4-1@20250805` is Claude Opus 4.1.
- `claude-opus-4@20250514` is Claude Opus 4.
- `claude-sonnet-4@20250514` is Claude Sonnet 4.

The `@` alone doesn't prove deprecation. Claude Haiku 4.5 uses `claude-haiku-4-5@20251001` and isn't marked deprecated. For the four that are, Google sets the lifecycle dates, so look up each retirement date on Google Cloud's "Anthropic Claude models on Agent Platform" page.